Speakers send short vanity links to a conference-agenda builder, and its agent opens them to collect bios. One link sits on an approved site but forwards to a personal portfolio, and the read fails.

When organization domain restrictions are set, Claude Managed Agents checks `web_fetch` against two lists: the organization's and the tool's own `allowed_domains` or `blocked_domains`. The check includes redirects. If either list excludes the requested URL, or any URL that a redirect leads to, the call returns an error result. `web_search` follows the matching rule and returns only results that both lists allow.

To make the link work, both the starting host and the portfolio's host must pass both lists. The developer can edit the tool's `configs` entry, but that is not enough if the organization's list excludes the portfolio; that list must then allow it too.